Processing a backlog of scanned ship manifests will take a maritime archive's Python worker about two days, so the developer wants one temporary token that covers the whole run. On Claude Platform on AWS, a short-term API key (a time-limited bearer token generated from AWS credentials) cannot last that long.

Twelve hours is both the default lifetime and the ceiling. The actual lifetime is the least of three values: the requested duration, the expiry of the AWS credentials behind the token, and 12 hours. Credentials that expire in three hours cut the token short accordingly.

The beta SDK client does not refresh short-term keys automatically. When a token expires, the application must generate a new one and construct a new client, so the worker needs a step that obtains a fresh token and rebuilds `AnthropicAWS` several times during the run.